It is tempting to score an app built on the Claude API by some observable behavior and assume that better results follow from it. That link is an assumption, and rounds of tuning will move whatever number the eval reports. So before iterating, a developer should ask whether the score reflects the actual outcome being pursued or only a presumed correlate of it. The `/claude-api hillclimb` flow, which improves an app against a fixed eval, calls for measuring the outcome itself.